**Model-invoked skill (Claude Code plugins)**

A model-invoked skill is a Claude Code skill that is activated by task context. In the template given by the example-plugin README in Anthropic's claude-plugins-official repository, its `SKILL.md` file opens with YAML frontmatter holding three fields: `name`, a `description` that states the trigger conditions for the skill, and `version`, shown with the value `1.0.0`.

```yaml
---
name: skill-name
description: Trigger conditions for this skill
version: 1.0.0
---
```